**A customer's legal bake-offs on the Claude for legal teams page**

Anthropic's Claude for legal teams page quotes a customer that evaluates every model against 24+ legal-specific scorers, among them citation accuracy, ungrounded case quotes, memory leakage and refusal correctness. Its reason is that "in litigation, an authoritative-sounding hallucination is worse than no answer." The customer said Claude wins its internal bake-offs every time on the metrics that matter for legal work, particularly grounding and citation faithfulness. The quotation names no specific Claude model version.